**Q: I cloned Anthropic's claude-quickstarts repository and spotted something called `first-run` in the computer-use folder. What is it for?**

It is a skill, a `SKILL.md` file of instructions for Claude, stored at `computer-use-best-practices/.claude/skills/first-run/SKILL.md`. Its job is to guide a new user through their first computer-use agent run with the computer-use-best-practices demo, a macOS-only reference implementation. The walkthrough has three parts. Claude first checks the environment, then runs one safe task that uses only the browser, and finally opens the trajectory viewer, where the user can see what the model saw during the run. The skill's own description reads: "Guide a new user through their first computer-use agent run (env check, safe browser-only task, then open the trajectory viewer)."